**Limiting the length of telemetry attributes in Claude Desktop**

An administrator who wants to cap how long a telemetry attribute from Claude Desktop can be sets an integer limit in the managed configuration. Release v2.31226.0 (2026-10-08) added this setting. Deployments that use a local file or bootstrap remote configuration put it in the `otlp` object, where `<integer>` stands for the chosen number:

```json
{
  "otlp": {
    "attrMaxChars": "<integer>"
  }
}
```

Deployments through MDM, by plist or registry, set the same limit under the key name `otlpAttrMaxChars`.